**I don't want pre-built proofs from Anthropic, just the raw log data for Access Transparency. What do I download, and is the format proprietary?**

Four of the six read-only endpoints under `/v1/compliance/transparency_log/` in the Compliance API serve that material:

| Endpoint | What you get |
| --- | --- |
| `GET /checkpoint` | The latest signed checkpoint |
| `GET /keys` | The verifier key set |
| `GET /tile/{level}/{index}` | A Merkle hash tile |
| `GET /tile/entries/{index}` | An entry bundle of leaf bytes |

A checkpoint states the log's origin, size and root hash, and a leaf is one serialized event. The format is open: checkpoints, tiles and entry bundles follow the C2SP tlog-tiles wire format exactly. The transparency log is in beta, so its endpoints and response shapes can change.